Tracking the cursor matters less when an agent can point at a page element directly. That is the explanation the browser-use-demo README in Anthropic's claude-quickstarts repository offers for treating `cursor_position`, the computer use action for reading the pointer's (x, y) location, as less relevant to browser automation. Reliable element-based targeting does that job instead, the README says, and it comes from the `ref` parameter.